An oncology trialist wants to judge a drug by how long patients go before their disease progresses. She asks whether an automated protocol workflow can compute her enrollment number as it would for a response rate.

It may not. The clinical-trial-protocol skill in Anthropic's anthropics/healthcare GitHub repository classifies survival and time to progression as time-to-event endpoints, and its Step 4 notes that the sample size calculator, `scripts/sample_size_calculator.py`, may not support them. If the primary endpoint is time-to-event, the skill tells Claude to use a pattern-based approach drawn from similar trials and to add a disclaimer. Her draft would then carry an estimate based on comparable studies, flagged by that disclaimer. The skill's README also states that generated protocols do not substitute for professional biostatistician review, FDA Pre-Submission meetings or legal review.